**We've already dealt with the inconsistent option and field names in the Zoom Probe SDK. That covers the compatibility risks the Zoom plugin flags, doesn't it?**

No, two more remain. The Probe SDK versioning reference in the partner-built Zoom plugin for Claude, found in Anthropic's knowledge-work-plugins repository, lists four compatibility risks, and naming drift accounts for only two of them. The third is the age of the browser support table relative to current browser versions, meaning the table can lag behind the browsers people run today. The fourth is "Runtime JS/WASM URL override mismatches": if you override the URLs that the JavaScript and WebAssembly (WASM) assets load from at runtime, those overrides can end up mismatched.